**Worked example: one restriction written in Python and in Terraform**

A team wants a Claude Managed Agent called "Coding Assistant" that uses the built-in tools but never fetches URLs. Managed Agents is in beta. The team first prototypes with the Python SDK, where agents are created through `client.beta.agents.create`:

```python
agent = client.beta.agents.create(
    name="Coding Assistant",
    model="claude-opus-5-6",
    tools=[
        {
            "type": "agent_toolset_20260401",
            "configs": [{"name": "web_fetch", "enabled": False}],
        },
    ],
)
```

Later the team moves the definition to the Terraform provider and decides to drop web search too. The toolset now goes in the `tools` argument of an `anthropic_beta_agent` resource, and names become keys: the toolset type keys the outer object and the tool name keys each entry.

```hcl
tools = [
  {
    agent_toolset_20260401 = {
      configs = [
        { web_fetch = { enabled = false } },
        { web_search = { enabled = false } },
      ]
    }
  },
]
```

Next comes a request to have shell commands confirmed before they run. Disabling `bash` would remove it entirely, so the relevant setting is `permission_policy` on the `bash` config entry. That field governs whether a tool's calls execute unconfirmed, wait for confirmation, or pass to the server for a per-call evaluation.

The last requirement is a lookup in the team's own ticket system, which no built-in tool covers. The team defines a custom tool: its application performs the lookup and returns the result so Claude can continue. Had the lookup been offered by an MCP server, the MCP connector would have been the route.